A school-bus routing vendor wants its agents' signed tokens to go to one gateway, `https://mcp-gateway.example.com`, and only to MCP servers under that address. The signing key is already on the server, and the developer is looking for where to declare this.

In self-hosted Claude Managed Agents, agent identity (short-lived tokens that name an agent) is enabled in the settings file through two edits. The developer lists the receiver's hostname, `mcp-gateway.example.com`, in `mcp.allowed_hostnames` and adds this section:

```yaml
agent_identity:
  issuer: https://agents.example.com
  key_file: /run/cma-server/agent-identity/signing-key.pem
  direct:
    audiences:
      - audience: https://mcp-gateway.example.com
        urls:
          - https://mcp-gateway.example.com
```

The `issuer` is the URL where the public keys are published. Each `audience` names one receiver, an MCP server or gateway that checks tokens, and is written as an `https://` URL. The `urls` under an audience are the URL prefixes of the MCP servers that can receive a token for it.